**Worked Example: Describing a KRAS Experiment to Synthesize Bio**

Suppose a researcher using Claude wants human gene expression data comparing a KRAS knockout with a control. The Synthesize Bio plugin from the Claude marketplace takes such a request in plain language.

*Step 1: Get set up.* The marketplace listing has an "Add to Claude" link, and it names https://www.synthesize.bio/ as the place to register for an account.

*Step 2: Describe the experiment.* The researcher states the comparison in words. One of Synthesize Bio's own examples fits exactly:

```
KRAS knockout vs control
```

A colleague studying lung cancer could use the other published example, "tumor vs normal lung tissue".

*Step 3: Consider the modality.* The plugin supports two kinds of RNA sequencing (RNA-seq) data. Bulk RNA-seq gives expression for a whole sample, and single-cell RNA-seq gives it for individual cells. Either is available for generated data.

*Step 4: Receive generated profiles.* Synthesize Bio's listing states that, from the description, the platform generates realistic human expression profiles using its Gene Expression Model (GEM).

*Step 5: Work with the data through Claude.* The plugin gives Claude six tools:

```
resolve_sample_metadata
analyze_gene_expression
get_analysis_results
get_saved_analysis_report
annotate_genes
get_counts_data_url
```

Three of the six names begin with `get_`: `get_analysis_results`, `get_saved_analysis_report` and `get_counts_data_url`. The other three begin with a different verb each: `resolve_sample_metadata`, `analyze_gene_expression` and `annotate_genes`.